An owner on a Team or Enterprise plan who wants one site policy for both the Claude in Chrome extension and Claude Cowork's built-in browser (part of the Claude Desktop app) sets it up just once. No second list exists for the built-in browser. Website access in both is controlled by the same allowlist and blocklist, which belong to the Claude in Chrome admin controls.